**I'm new to tool use. Who sends what, and in which order, when a tool is async?**

On the Claude Messages API, with a supported model such as Claude Opus 5.6, an async call goes through five steps:

1. Claude calls the slow tool with a `tool_use` block.
2. Your app starts the work and sends a `tool_result` block with `status: "running"`, which tells Claude that the call isn't finished.
3. The conversation continues. Claude can make other calls and reply to the user, and then it waits or ends its turn.
4. The tool returns its output, and your app sends that outcome in another `tool_result` block.
5. Claude answers.

Your app does the running and the sending in steps 2 and 4, which can be minutes apart.